**Design note: owning refusal handling in a Claude Fable 5.1 application**

*Context.* Our service requests Claude Fable 5.1 through the Claude API and needs an answer from another model when a request is declined. We compared client-side fallback with a retry that we write ourselves.

*Client-side fallback.* It handles earlier `thinking` and `redacted_thinking` blocks for us. It also carries a fallback state, which is how it keeps subsequent turns on the model that answered.

*Our own retry.* We would implement three steps:

1. Detect that the response is a refusal.
2. Send the request to a second model.
3. Keep the conversation on that second model.

Step 2 has constraints. A retry that redeems fallback credit with a credit token must go to a permitted fallback model, which for Claude Fable 5.1 means `claude-opus-5` or `claude-opus-4-8`. It must send the earlier thinking blocks unchanged, because removing them fails the token's match, and it must drop `fallbacks`. A retry with no token can go to any model. Claude Opus 4.8 runs without thinking when the `thinking` field is absent. To keep thinking on, `{"type": "adaptive"}` has to be on the first request too, since adding it only on the retry fails a token's match.

Step 3 is the work that the fallback state performs in the client-side option. In our own code it means storing the answering model with each conversation.

*Returning to Claude Fable 5.1.* If a conversation moves back to the originally requested model, that model reads the thinking from both itself and the fallback model. The exception covers the pairs that work only on the cloud platforms named in the Preserved thinking documentation, so we verify our pair against it. The reverse does not hold: neither Claude Opus 5 nor Claude Opus 4.8 can read the thinking of Claude Fable 5.1 after it declines.